AI Fluency for Scientists, a beta course on Claude Academy, is aimed at working scientists in the life sciences. That audience covers three kinds of work: bench, computational and clinical. The course sets no prerequisite in AI, so a life scientist who has never used an AI tool such as Claude can begin with the first lesson.